Ory Claude MCP is the MCP server included in the Ory Agent Plugin, which is Ory's plugin for Claude Code in the Claude plugin marketplace. The marketplace listing marks it "Runs on your computer", meaning the server executes on the user's own machine. It is one component of the plugin, next to the skills, slash commands and hooks that ship with it.